`inline-tools-2026-09-15` is the Claude API beta required for defining a tool inside a message. It belongs with mid-conversation system messages and tool changes. The beta is relevant to preserved thinking, the check binding `thinking` blocks to their earlier conversation on models such as Claude Fable 5.1. Without it, a same-name tool definition change, or a connector that re-lists its tools, has no natural append-only form that leaves already-sent content untouched.